**Server-managed settings diagnostics in Claude Code**

Server-managed settings diagnostics arrived in Claude Code 2.1.248 and have two parts. The first is a warning at startup when the server-managed settings fail to load. The second is a line in the `/doctor` and `/status` commands that explains a load failure, or says why the settings weren't fetched. The listed reasons for not fetching them are use of Bedrock, Vertex or a third-party provider, and a custom `ANTHROPIC_BASE_URL`.